Developers who structure permission checks in their own Zoom integration backend can work from a list of six practices: check permissions upfront, fail fast with clear errors, degrade gracefully, keep an audit log, follow least privilege, and cache token information. That list appears under "Best Practices" in `authorization-patterns.md`, a reference file of the partner-built Zoom plugin for Claude. The plugin lives in the `anthropics/knowledge-work-plugins` repository on GitHub, and the practices describe application-side logic, not how Zoom authorizes requests internally.